**Ruby dev. My `tool_runner` code already works. Can I count on a session version for Managed Agents too?**

*This is what I have today:*

```ruby
runner = client.beta.messages.tool_runner(
  model: Anthropic::Model::CLAUDE_OPUS_5_6,
  max_tokens: 1024,
  tools: [CalculateSum.new],
  messages: [{role: "user", content: "What is 15 + 27?"}]
)
```

Don't plan on it. The snippet above is the Ruby SDK's tool runner for the Messages API, a beta helper that runs the agentic loop for you. Claude Managed Agents uses a session tool runner, which executes your tools for a session's custom tool calls while the session runs the loop. The SDKs with that session tool runner are Python, TypeScript and Go. Ruby is in the same position as C#, Java and PHP: each has a tool runner, and none belongs to that group of three.